Section 3 of the Anthropic Terraform project's Individual Contributor License Agreement (CLA) v2.2 grants a patent license from the contributor to Anthropic, PBC and recipients of software it distributes. The license is perpetual, worldwide, non-exclusive, no-charge, royalty-free, and irrevocable except as section 3 itself states. It permits making, having made, using, offering to sell, selling, importing, and otherwise transferring the Work, meaning products Anthropic owns or manages. Only patent claims licensable by the contributor are covered, and only where they are necessarily infringed by the contribution alone or in combination with the Work it was submitted to.